# Glossary: Package Names Met While Upgrading the `anthropic` Python SDK to 1.x

**`anthropic`**: The SDK itself. Its requirement moves to a published 1.x release, written in whatever pin style the project already follows, and the lockfile is regenerated afterward.

**`httpx`**: The HTTP library under the 0.x releases. On 1.x, objects passed to or received from the SDK have to come from `httpx2`, and that includes custom transports, auth flows and event hooks. A project gets there by one of two routes: it edits the imports for those objects, or it installs the alias described below.

**`httpx2`**: The HTTP layer of SDK 1.x. It is the maintained fork of `httpx` by that library's original author, published by Pydantic at `github.com/pydantic/httpx2`, with versions on the 2.x line. Reviewers and supply-chain scanners flag unfamiliar names as possible typosquats (look-alike package names), but this package is the SDK's own dependency. A project whose code imports it declares `httpx2>=2.0`.

**`httpx2.alias_httpx()`**: The alternative to editing imports. The call belongs at the top of an application entry point:

```python
import httpx2

httpx2.alias_httpx()
```

**`respx`, `pytest-httpx`, `vcrpy`, OpenTelemetry, Sentry**: Mocking and instrumentation tools that patch `httpx`. Since SDK 1.x runs on `httpx2`, each of these that a project uses needs to be covered by the `httpx2.alias_httpx()` call.

**`httpx-aiohttp`**: A package that is dropped during the upgrade. Remove it from the manifest, and clear it from an existing environment with:

```bash
pip uninstall httpx-aiohttp
```